**Q: Writing an MCP tool that kicks off a lengthy data import. It'll be reached from claude.ai via our Claude Enterprise tunnel. Can I count on each call finishing cleanly?**

You can't, because a call that goes through a Claude Enterprise MCP tunnel may be interrupted. Anthropic's recommendation is to make long-running tools on the Model Context Protocol (MCP) server safe to repeat. For your import, that means a second invocation after a cut-off first attempt should do no harm, for example by not loading the same records twice. Design the tool with that repeat in mind from the start, and read the tunnel's limits for MCP servers, which cover interrupted calls.